The URL of a webhook endpoint in Claude Managed Agents (beta) tells Anthropic where to deliver events, and it has three requirements: the HTTPS scheme, port 443, and a publicly resolvable hostname. The resolved address also matters at connection time. Should the URL resolve to a non-public IP address when Anthropic connects, the endpoint is set to `disabled` immediately. Its machine-readable `disabled_reason` then reads `auto-disabled: endpoint URL resolved to an invalid address`.